Anthropic's Claude Opus 5.6, requested with the ID `claude-opus-5-6`, arrived on December 21, 2026. It was built for long-running agentic coding and knowledge work. At launch, input cost $4 USD per MTok (million tokens) and output cost $20 USD per MTok. One condition comes with access: Claude Opus 5.6 requires 30-day data retention, unless the organization is eligible to use it with zero data retention (ZDR).